**If I attach a Claude Tag Bundle at the workspace level, public channels stay out of it unless I add them, right? And what do I pass?**

That's mistaken: a Bundle (a named set of access for Claude) attached to a Slack workspace also reaches the workspace's channels, public ones included. Since channel members can use Bundles through Claude, keep sensitive ones on private channels instead. When workspace-wide reach is what you want, get the `slws_` ID from List Slack Workspaces and send it in Python:

```python
client = anthropic.Anthropic()

target = client.beta.organization.claude_tag.bundles.targets.create(
    "capp_011CZkZjLP1cWxj5EtMmdgbq",
    target={
        "type": "slack_workspace",
        "slack_workspace_id": "slws_011CZkZnWa7xPc3uJfZe5LgT",
    },
)
```

The call needs an Enterprise Admin API key with `write:claude_tag`. The Claude Tag API is in beta for Claude Enterprise organizations only.